An event planner juggles several weddings at once. She keeps a text file listing which couple booked which florist and which venue goes with which date, and she pastes it in at the start of each session with her assistant model.

The Memory server addresses this. It is a current official reference server for the Model Context Protocol (MCP), whose servers let language models securely access tools and data sources. Memory is a persistent memory system based on a knowledge graph. It is TypeScript-based and runs directly with `npx`:

```bash
npx -y @modelcontextprotocol/server-memory@2.2.2
```

The version should always be exact. She checks npm for the current one and updates the pin when a security fix is released, and the pin does not cover the package's dependencies. Its code is in `src/memory` of `modelcontextprotocol/servers`.